A dropped stream is a cancelled stream in the Anthropic Rust SDK, the beta client for the Claude API. The rule extends past streaming: dropping any request that hasn't finished cancels it too, including one made with `create()`. In the code below, the program reads the first event from `create_stream()` and then drops the stream instead of continuing to read it.

```rust
let mut stream = client.messages().create_stream(params).accumulate().await?;
let first = stream.try_next().await?;
drop(stream); // cancels the stream
```